**I need a nightly job that runs with nobody watching. Is Claude Code's `/loop` the right tool?**

Not for unattended work. `/loop` and other session-scoped scheduled tasks fire only while Claude Code is running and idle. For cron-driven automation that must run on its own, pick one of these:

- **Cloud scheduled tasks** run in the cloud on a schedule, via API call, or on GitHub events. Your machine can be off, but they have no access to your local files.
- **GitHub Actions** runs the job in CI through a `schedule` trigger.
- **Desktop scheduled tasks** run locally on your machine. They need the machine on but no open session, and they can reach local files.